**Avoiding hand-written JSON Schema for agent results**

A developer who wants autocomplete and type checking on the data an agent returns, without writing JSON Schema manually, can describe the shape in a schema library. The library produces the JSON Schema, the Claude Agent SDK validates the agent's structured output (its final JSON result) against it, and the same definition then turns the response into a fully typed object. For Python projects the library is Pydantic, and for TypeScript projects it is Zod.

```python
from pydantic import BaseModel


class FeaturePlan(BaseModel):
    feature_name: str
    summary: str


schema = FeaturePlan.model_json_schema()
```